# How to create an MCP tunnel with the Claude API

An MCP tunnel gives you an Anthropic-assigned hostname through which traffic to Model Context Protocol (MCP) servers is routed. You create one with the Create Tunnel endpoint, `POST /v1/tunnels`, which belongs to the Claude API's Tunnels API. That API is in research preview and may change without a deprecation period.

**1. Set the headers.** The endpoint accepts `anthropic-version`, `anthropic-beta` and an optional `anthropic-workspace-id`. Every Tunnels API request needs `mcp-tunnels-2026-06-22` in `anthropic-beta`.

**2. Decide on a name.** The request body has one parameter, `display_name`. It is optional and takes either null or a string of 1 to 255 characters that people can read.

**3. Send the request** to `https://api.anthropic.com/v1/tunnels`:

```bash
curl https://api.anthropic.com/v1/tunnels \
    -H 'Content-Type: application/json' \
    -H 'anthropic-version: 2026-10-21' \
    -H 'anthropic-beta: mcp-tunnels-2026-06-22' \
    -H "Authorization: Bearer $ANTHROPIC_API_KEY" \
    -d '{
          "display_name": "Internal MCP servers"
        }'
```

On success the API answers with status 200 and the tunnel object. Send the request once per tunnel that you want, because creation is not idempotent.

**4. Add a CA certificate.** A 200 response means that the tunnel exists, but it does not yet carry anything. The new tunnel refuses MCP traffic until it has at least one CA (certificate authority) certificate, so plan that step before pointing any MCP server URL at the tunnel.